**Connected tools in Claude's voice mode**

Claude's voice mode can reach the tools a user has connected to Claude, such as Gmail and Slack. This ability came with the beta update Anthropic announced on July 23, 2026. How many tools are reachable depends on the plan. The Free plan includes one connected tool in voice mode, and paid plans include all of the tools the user has connected.